Lena looks after the plugin library at a biotech company on Claude Enterprise through a custom role. She wants to turn on a plugin for the lab operations team only, but her role was set up with library permissions and nothing else.

Setting a plugin's availability for a user group has a two-part requirement for custom roles. The role needs **Libraries** set to **Can manage** and also **Identity & Access** set to **Can view**. Owners and Primary Owners can set group availability without a custom role.

So Lena has two routes: ask an Owner or Primary Owner to make the change, or have her role updated in the roles editor at **Organization settings > Roles** so that it carries both permissions. With both in place, she opens the plugin's menu on the **Inventory** tab or **Plugins** page and selects **Group access…**. Group availability exists on Enterprise plans only.